**`action` and `mode` on `ccr_agent_proxy_rule_created`**

`action` and `mode` are two fields of the Compliance API activity `ccr_agent_proxy_rule_created` (`GET /v1/compliance/activities`), which records a new rule for handling a session's outbound requests in a Claude Code agent proxy profile. `action` says what the rule does with a matching request: `"allow"`, `"deny"`, `"require_approval"` or `"unspecified"`. `mode` says whether the rule is in effect: `"enforce"` for enforced, `"shadow"` for only observed, `"disabled"` for switched off, or `"unspecified"`.